Every night, a genealogy site wants a report of what its research agent did for each customer that day. The developer's script connects to each Claude Managed Agents session's stream, reads for thirty seconds, and writes out an empty file.

The script is using the wrong endpoint. `GET /v1/sessions/{id}/events/stream` is a Server-Sent Events connection for live activity only. On connecting, a client receives no snapshot of the session's current state and no earlier events, only what happens from that moment on. For a session that finished hours ago, there is nothing new to deliver.

A full record comes from the list endpoint:

```
GET /v1/sessions/{id}/events
```

The list is paginated, so a raw HTTP script has to read every page to cover a long session. In the Python SDK the same list is `client.beta.sessions.events.list(session_id=session_id)`.